Marta runs a small translation agency and wants an automated assistant that sorts incoming jobs and drafts replies to clients. A colleague recommends a Python library from Anthropic, but the old tutorial he forwards calls it the Claude Code SDK, and Marta assumes that a tool with that name is only for programmers' chores.

The library she needs is the Claude Agent SDK for Python. It is the same product under a newer name: version 0.1.0 renamed the Claude Code SDK to the Claude Agent SDK, to reflect that it builds AI agents across all domains, not just coding. Tutorials written for releases before 0.1.0 use the old name. Because 0.1.0 also brought breaking changes, such as the options type `ClaudeCodeOptions` becoming `ClaudeAgentOptions`, Marta should update code from those tutorials before she runs it.